**Choosing a work endpoint in the Claude API's beta Environments API**

Each endpoint below sits under `/v1/environments/{environment_id}/work`, where `{environment_id}` identifies an environment and `{work_id}`, when present, identifies one work item in it.

**Do you want to see which work items an environment has?** Use List Work Items, `GET /v1/environments/{environment_id}/work`. It lists the work items in that environment.

**Do you want statistics about the queue?** Get Queue Statistics is the endpoint for that. Send `GET /v1/environments/{environment_id}/work/stats` to get statistics about the environment's work queue.

**Does a work item's metadata need to change?** Send `POST /v1/environments/{environment_id}/work/{work_id}`, the Update Work Item endpoint, which applies merge semantics when it updates the metadata. The method matters here, because a GET request to the same path is Get Work Item, which retrieves detailed information about the item.

**Are you wondering whether your code must send heartbeats?** Record Heartbeat is available at `POST /v1/environments/{environment_id}/work/{work_id}/heartbeat`, but you do not need to invoke it directly. The pre-built environment worker provided in the SDKs and CLI calls it automatically as part of orchestrating sessions with self-hosted sandbox environments. The endpoint is documented as a reference. Poll for Work (`GET /v1/environments/{environment_id}/work/poll`) and Acknowledge Work (`POST /v1/environments/{environment_id}/work/{work_id}/ack`) carry the same note: the worker calls them automatically.

Listing items and reading queue statistics are GET requests that need only an environment ID. Updating metadata and recording a heartbeat are POST requests that also need a work item ID.